For Polish and EU legislation, case law, decisions, registers and legal calculators inside Claude, the Claude marketplace lists a plugin that reaches them through an MCP connector. Its own listing describes these legal sources as verified and warns that the answers are for information only ("nie stanowią porady prawnej", they are not legal advice). Both the plugin and its connector are called Lawtern.